Mateo writes data pipelines and has several skills and a plugin switched on for his claude.ai account. He starts a cloud session in his team's environment and finds that Claude has none of them. He wonders whether he disabled something by accident.

His account is fine. His team runs a Claude Code self-hosted environment (public beta, Team and Enterprise plans), meaning its own runner machines execute the sessions, and the platform team configured those runners with `CLAUDE_CODE_USE_BEDROCK=1`. Self-hosted sessions that send model requests to Amazon Bedrock, or to Google Cloud's Agent Platform (formerly Vertex AI), don't download the skills or plugins enabled for a person's claude.ai account. This is one of the ways they differ from sessions on the Anthropic API. Platform engineers planning a move to either provider should expect account-level skills and plugins to be absent from these sessions.